When a team runs Claude in GitHub workflows through Amazon Bedrock, Google Vertex AI or Microsoft Foundry, OIDC (OpenID Connect) is the only authentication method documented for it. The rule is worded this way: "Bedrock, Vertex, and Microsoft Foundry use OIDC authentication exclusively." It applies to Claude Code Action (`anthropics/claude-code-action`), the action that brings Claude Code to GitHub pull requests and issues, and it appears in that repository's `docs/cloud-providers.md`.